An engineer building an internal tool for a museum wrote detailed guidance for cataloguing artifacts, yet Claude often answers cataloguing requests without using it. The guidance is an Agent Skill, and its description says only "Helps with the collection."

The first place to look is the Skill's metadata. At startup, only the `name` and `description` of each Skill are pre-loaded; Claude reads `SKILL.md` itself only when the Skill becomes relevant. Claude relies on those two fields when determining whether to trigger the Skill for the current task, which makes them particularly critical. They should state clearly both what the Skill does and when it should be used. A stronger `description` would be: "Creates catalogue records for museum artifacts in the house format. Use when the user asks to catalogue, accession or describe an object." The `name` should be similarly specific about the cataloguing job.